**I'm mocking HTTP calls for tests around the Anthropic TypeScript SDK's organization methods. The `update` calls are PATCH or PUT, correct?**

They are POST. These beta `update` methods under `client.beta.organization` all send an HTTP POST, not PUT or PATCH, to endpoints under `/v1/organizations/`:

- `users.update` for organization users
- `workspaces.update` for workspaces
- `workspaces.rateLimits.update` for workspace rate limits
- `workspaces.members.update` for workspace members
- `workspaces.serviceAccounts.update` for workspace service accounts
- `complianceSettings.update` for compliance settings
- `ipAllowlist.update` for the IP allowlist
- `providers.google.projects.dataControls.update` for Google project data controls

For example, `client.beta.organization.users.update(userID, { ...params })` on your Anthropic SDK `client` sends POST /v1/organizations/users/{user_id}. Your mocks for these methods should match on POST.